The Top connectors and Top skills cards in Claude Enterprise analytics don't yet include the "Chat and Cowork unified" line. That line is where most of a member's chat and Claude Cowork usage is reported once the member has unified Claude, the experience that combines the two. An admin reading either card after members move should remember that usage on the unified line is missing from it for now.